**Two symptoms in an agent's traces**

Reviewing traces from a Claude API agent may show a long run of back-to-back tool calls, each one a separate round trip through Claude's context. It may also show a single tool dumping a huge result of which a small part is useful. Either pattern is a reason to leave standard tool use for an approach where a script makes the calls and trims the data before it reaches the context window. That approach is programmatic tool calling.